Scattered through a gardening-advice chatbot's Java code are hand-typed strings that switch on pre-release Claude API features. One of them contained a typo, and the developer has started a private constants file so that it cannot happen twice.

The Claude API Java SDK already has that file's equivalent. The names that enable beta features, known as beta flags, are defined as constants in `AnthropicBeta`, which is imported from `com.anthropic.models.beta`:

```java
import com.anthropic.models.beta.AnthropicBeta;
```

Referring to a constant lets the compiler catch a misspelled name, which a raw string does not.

The package is easy to confuse with its longer neighbour. `com.anthropic.models.beta` contains `AnthropicBeta`, whereas `com.anthropic.models.beta.messages` contains the beta-endpoint types such as `BetaMessage` and the beta `MessageCreateParams`, used by `client.beta().messages()`. The chatbot's beta code imports from each package separately.